How much of a two-model team's saving comes purely from billing tokens at the cheaper rate? The Managed Agents API reports real bills through `usage.list_cost`, but it cannot supply that hypothetical. The Claude Cookbook's orchestrator-pattern example answers it in Python by taking the token counts the team actually used and charging all of them at frontier rates through its rate-table helper `counterfactual_cost`, storing the sum as `frontier_team_cost`. Next to it, the example prints `solo_cost / split_cost`, the solo frontier agent's real bill divided by the team's, for that pair of runs.

```python
# split_threads: the team session's threads; ORCHESTRATOR_MODEL: the frontier model ID
frontier_team_cost = sum(counterfactual_cost(t.usage, ORCHESTRATOR_MODEL) for t in split_threads)
print(f"\nsolo / split cost ratio on this pair of runs: {solo_cost / split_cost:.1f}x")
print(f"the split team's workload at all-frontier rates: ${frontier_team_cost:.2f}")
```